**Q:** Right after signing in, Claude Code quits with `Cloud gateway <address> refused managed settings for this account (403): Claude Code may not be enabled for your organization`. What's blocking this user on Claude for Government?

**A:** Whether it appears at start or right after sign-in, the likely cause is that the **Claude Code** switch is off at a level that applies to the user: tenant, organization, or directory group. The switch is off by default. Turn it on under Product availability on the **Config** page at the level that has it off, then have the user start Claude Code again. At the tenant level you can choose **Reset to default** instead, which lets each organization's own switch decide. Claude Code is in early access in Claude for Government.